Suppose a Java service logs its Foundry endpoint at startup and you are upgrading it from v2 of the Claude API Java SDK to the major version built for API version `2026-10-21`. The address you want always ends in `/anthropic`. It comes from one of two places: a base URL that you configured, or one built from the resource. The old getter, `getBaseUrl()`, is gone from `FoundryBackend` after the upgrade, so read that address with `baseUrl()`.

```java
// backend is a FoundryBackend
backend.baseUrl();
```